An online retailer already blocks certain prompts to Claude. Its developer has written new rules for uploaded supplier documents and wants a dry run without loosening the existing blocking.

Inference hooks for Claude Enterprise offer shadow mode, in which the AI security server returns verdicts and a deny blocks nothing. There is no shadow mode for files alone. Selecting it to trial file checks (in beta) also stops blocking prompts and tool calls.

To keep enforcing those, the developer leaves **Mode** unchanged and runs the trial inside the server. For each file frame, the message sent for a checked file, the server returns `allow` and logs the verdict that it would have returned. This approach carries a risk: failed file frames then count toward the circuit breaker, and a trip also stops prompt checks. Once the logs look right, the server returns its real verdicts.